Under 100KB is the size that the Skills Cookbook treats as reasonable for an example dataset. The format depends on the shape of the data: tabular data goes in CSV and structured data goes in JSON, with headers and proper formatting included. The content should be realistic financial data, and a notebook references it with pandas. These rules, listed in the claude-cookbooks file skills/CLAUDE.md under "Creating Sample Data", apply to files placed in the `sample_data/` directory.